**Subscribing a Zoom Video SDK App to stream notifications**

A developer building on the Zoom Video SDK who wants webhooks when a session's RTMS stream opens or closes has two things to do in Zoom Marketplace. First comes the settings page of the Video SDK App. Second is adding an Event Subscription, and the events chosen for it carry the `session` prefix: `session.rtms_started` and `session.rtms_stopped`. The partner-built Zoom plugin in anthropics/knowledge-work-plugins documents this in its RTMS webhooks reference, separately from the General App steps used for meetings and webinars.